**I'm estimating the effort to move to Claude Platform on AWS. We call `client.messages.create` in dozens of places and use `client.beta.sessions` too. How many call sites change?**

The change is in the place where you construct the client. After the AWS client is built, you use it exactly as you would `Anthropic()`: `client.messages.create(...)` and `client.beta.sessions.*` are called the same way, with bare model IDs such as `claude-opus-5-6`.

In Python, install `pip install -U "anthropic[aws]"` and swap the construction:

```python
from anthropic import AnthropicAWS

client = AnthropicAWS()
```

Supply the AWS region and workspace ID, through constructor arguments or `AWS_REGION` and `ANTHROPIC_AWS_WORKSPACE_ID`, because neither has a default. Budget a little time to check per-feature exceptions to first-party parity for the features you use.